The `Cross-matter context:` flag in the commercial-legal plugin's practice-level CLAUDE.md (anthropics/claude-for-legal) controls whether skills may read across matter folders, each of which holds one client's or engagement's files. Setting it to `on` gives a limited permission. The matter-workspace skill allows cross-folder reading only when the user explicitly asks, as in "compare our position on liability caps across the last five vendor matters". Without such a request, the default with the flag `on` is still to load only the active matter.